**Q: Fast mode costs extra. When should it go into a latency comparison on the Claude API?**

Fast mode is a paid lever, so it joins model, effort and thinking as a fourth axis of the search in three cases:

- your cost limit per task has room for it;
- you want to know what it buys;
- it is paired with savings, such as a smaller Claude model, that could keep total cost per task within the limit.

The third case means a tight limit doesn't rule it out automatically. If none applies and no such pairing looks promising, leave it untested and list it among the options as "not tried: above your cost limit", along with its current published price.